**If we do want a spreadsheet alongside the earnings update, what is supposed to be in it?**

Four components. When an XLS model is created for an earnings update, the earnings-analysis skill in Anthropic's anthropics/financial-services repository says it should include a quarterly model tab, updated annual projections, a revised DCF (discounted cash flow valuation), and an updated comps analysis (a comparison with comparable companies). This list belongs to Step 14 of the workflow, which is optional: the skill names the DOCX report as the primary deliverable for an earnings update, so these four items apply only if you choose to build the spreadsheet.